The Memory tool is part of Claude Platform's tool lineup, next to Bash, Text Editor and Code Execution. Two elements define how it works: commands and a directory structure. Implementation patterns for the tool are documented too, so a developer building with it has three topics to study, namely which commands exist, how the directory structure is organized, and which patterns to follow.